A museum's outreach coordinator is drafting the last clip of a short promo and has written that the visitor gazes at the wall while the camera stays still. The QuickDesign skill calls a line like "she quietly looks at the wall, camera holds steady" a "frozen recipe". It says that a closer, the final segment, needs two things.

The first is an action-loaded reference image showing the subject mid-gesture: pointing at something, mid-stride, head turning, or a hand reaching toward an object. It can be generated with nano-banana-2 if needed. The second is action lines with motion verbs, as in the skill's example: "She lowers her hand from the wall, takes a small step back, and gives a soft shrug-smile".

A closer where the subject does nothing in the final pose produces dead output, so the skill says always to design it with a small movement payoff.